A `claude_project_document_uploaded` activity record in the Claude Compliance API supplies metadata for a project document even after the document is deleted. The record shows who uploaded the document, when, and to which project. It does not show the document's name. It is useful after a project-document 404 when only the metadata is needed.